**Auto memory in Claude Code and its four note types**

Auto memory lets Claude build up knowledge across Claude Code sessions without you writing anything. Claude saves notes for itself as it works and labels each with a `type` field in the memory file's frontmatter:

- `user`: your role, expertise, and working preferences
- `feedback`: corrections you give and approaches you confirm
- `project`: ongoing work, deadlines, and decisions that can't be derived from the code or git history
- `reference`: where information lives outside the project, such as an issue tracker or dashboard